**Q: I thought redacting an old version of an agent memory removed that version from the history entirely. Is that right, and would it show up in the Claude Compliance API?**

That isn't how redaction works. Redacting a historical version of an agent memory document scrubs the stored content of that one specific version, but the version itself continues to exist in the history. The content is removed and the version's existence is preserved.

The action has its own activity type in the Claude Compliance API feed (`GET /v1/compliance/activities`): `platform_memory_version_redacted`. When you see that type, read it as "a historical version of an agent memory document was redacted," with the version still present in the history afterward.